`[verify]` and `[verify-pinpoint]` are two tags for model-knowledge citations in the launch-review skill of Anthropic's product-legal plugin (claude-for-legal repository). `[verify]` covers citations that are real but should be checked: specific implementing regulations, agency guidance, enforcement actions, case holdings, thresholds, effective dates and post-2023 amendments. `[verify-pinpoint]` covers pinpoint citations, meaning specific subsection letters, volume/page numbers and paragraph numbers. According to the skill, pinpoints carry the highest fabrication risk and should always be verified against a primary source.